Claude Code cloud scheduled tasks, formerly routines, belong to your individual claude.ai account, and their runs count against that account's usage and limits. Whatever a task does through your connected GitHub identity or your connectors appears as you. Commits and pull requests carry your GitHub user. Slack messages, Linear tickets, and other connector actions use the accounts you linked for those services. The feature is in research preview.